Interactive connectors in Claude, built with MCP Apps, let users open and interact with tools inside a conversation. Anthropic's announcement of January 26, 2026 listed nine tools that could be used directly in Claude: Amplitude, Asana, Box, Canva, Clay, Figma, Hex, monday.com and Slack, which the list labels "from Salesforce."